`ccr_session_feedback_submitted` and `ccr_session_file_added` are two Claude Compliance API activity types about Claude Code sessions, returned by GET `/v1/compliance/activities`. The first records a user sending Anthropic feedback on a session together with part of the session's transcript or the ID of a model response in it. The second records a user adding a file to a session. Neither is a complete record: not every such feedback report produces its activity, and not every added file produces one.